The expiry warning on a Claude Enterprise MCP tunnel's page appears 30 days before the last valid connect token or certificate authority (CA) expires. It has three gaps. The server certificate is never covered. No warning shows while another install's token or CA lasts longer. And for the **Your own CA** option, 30 days is too late, because that CA must be replaced more than 90 days early.